**We already capture tool calls in our Claude Code hooks, and we also ship OTel events to a backend. Is there a shared key, or am I stuck matching on timestamps?**

You have a shared key, so timestamps aren't needed. Claude Code's OpenTelemetry event `claude_code.tool_result`, which is logged when a tool completes execution, includes a `tool_use_id` attribute that uniquely identifies that one tool invocation. The value is the same `tool_use_id` that Claude Code passes to hooks. Save it in whatever your hook records, then join those records to the `claude_code.tool_result` events on that field. Keep in mind that rejected tool calls emit no tool result event, so they have nothing to join to here.